Priya has just inherited a half-built Mac desktop app for video sessions, and she wants a checklist of the settings it needs before she can run it. The macOS environment variables reference in the Video SDK skill of the partner-built Zoom plugin, kept in the GitHub repository anthropics/knowledge-work-plugins, lists five variables for a macOS Zoom Video SDK app.

Three of them are required:

- `ZOOM_VIDEO_SDK_KEY`
- `ZOOM_VIDEO_SDK_SECRET` (required on the server only)
- `VIDEO_SDK_TOKEN_ENDPOINT`

The other two are marked as runtime values:

- `VIDEO_SDK_SESSION_NAME`
- `VIDEO_SDK_USER_NAME`

The split tells Priya where to look. She collects the key and secret from the Zoom Marketplace and the token endpoint from her backend deployment config. The session name and user name arrive while the app runs, from the app's workflow and the user's profile.